Moving a conversation from one API account to an unrelated one doesn't carry Claude's earlier reasoning along on four models: Claude Sonnet 5.5, Claude Haiku 5.5, Claude Fable 5.2, and Claude Mythos 5.2. With these models, only two kinds of account can read that reasoning, namely the one that produced it and any account linked to it. The restriction applies to thinking blocks, the encrypted form in which the Messages API returns reasoning and in which developers send it back on later turns.